# How to fill in `enumeration.json` for the asset-comps skill

`enumeration.json` is the Phase 1 file of the asset-comps skill in the anthropics/life-sciences repository. It records every competitor found for the subject asset, the drug being compared.

1. Create the four top-level parts: `subject_asset`, `competitors`, `threat_summary` and `anomaly_flags`.

2. Describe the subject asset with its `name`, `company`, `indication`, `target`, `mechanism`, `stage` (with region), `key_data`, `stated_timeline` and `sources`. Add "(assumed)" to the indication only if the run chose it. If there are no company-stated milestones to record, write "Not publicly available" in `stated_timeline`.

3. For each competitor, set `stage` to its stage in the subject asset's indication: Preclinical, Phase I, Phase II, Phase III, Under review, Marketed, Withdrawn or Discontinued. Put the region or regions where that stage holds in `stage_region` (US, EU, China, Japan, global and so on) and the supporting URL in `stage_source_url`.

4. Keep higher stages in other indications or regions out of `stage`. They go in `other_stages`, which reads "none" when there are none.

5. List code names, brand names or a regional partner's name under `aliases`.

6. Assign one `category` from six values: `same_target`, `target_specific_soc`, `baseline_soc`, `adjacent_mechanism`, `other_pipeline` or `withdrawn_failed`. Give the drug a numeric `threat_level`.

7. Group the drug names by level in `threat_summary`:

```json
"threat_summary": {
  "level_1": ["drug1", "drug2"],
  "level_2": ["drug3"],
  "level_3": ["drug4"],
  "level_4": ["drug5"]
}
```